# Three ways to look: a comparison within Jotform's Survey Builder plugin for Claude

Jotform Inc. makes Survey Builder, a plugin in the Claude marketplace for creating, editing and sharing Jotform surveys, managing response collection and exploring permitted replies. It carries the "Verified" developer tier, which marks plugins from developers whose identity Anthropic has verified.

Three of the plugin's components are described with words for looking at things: browse, preview and explore. They differ in what they look at.

| Component | What it looks at | What it does | Where it points next |
|---|---|---|---|
| `find-surveys` | Survey forms | Browses or finds them | `show-survey`, to preview a selected one |
| `show-survey` | One survey | Previews it without changes | `share-survey`, for the live link |
| `survey-results` | Answers to a survey | Explores responses, ratings, recommendation scores, themes and individual replies | No other component is named |

The first two form a sequence. A user who does not yet have a particular form in view browses or searches with `find-surveys`, then previews the chosen form with `show-survey`. That preview leaves the survey as it was. Anyone who needs the survey's live link gets it from a different component, `share-survey`.

The third component examines what respondents submitted rather than the form itself. A question about ratings, about recommendation scores, about themes in the answers or about one particular reply is a job for `survey-results`.